**Q: Where's the switch to stop my artifacts from calling Claude? I can't find "AI-powered artifacts" anywhere.**

Look in Settings > Capabilities. In the updated Settings layout, the AI-powered artifacts setting is named "Artifacts that use Claude," which may be why you missed it. It turns off the ability to call Claude for legacy artifacts, which are those made in a chat before September 16, 2026.

New artifacts handle this another way. The first time a new artifact wants to use Claude, it asks you for permission.